Every night, a travel booking company pushes its Slack configuration for Claude from a Git repository. Every afternoon, someone edits a setting by hand or switches Claude on in another channel, and the live state drifts from the repository. The DevOps engineer wants a lock but fears it would break the nightly job too.

Claude Tag read-only mode fits this case. Claude Tag is Claude in Slack, and read-only mode is a switch that an organization owner turns on. It stops people from turning Claude on by hand, and it stops most manual changes between sync runs. It doesn't block API requests, so the job's calls to the Claude Tag API (beta, Claude Enterprise organizations only) keep working.

The engineer asks an owner to enable it. Because the mode stops most manual changes, not all, each sync should still compare stored values with the repository.